**First time reading a bucket policy here. How much of the EFS one grants access, and how much blocks it?**

It mostly blocks. The policy on a customer-held S3 bucket for Enterprise Frontier Safeguards (EFS) on Claude Platform has five statements. Four deny with principal `*`: `NobodyHardDeletesSlabVersions`, `OnlyThisStacksAnthropicRoles`, `NoAnthropicRoleUnderAPath` and `RequireTls`. The single allow is `S3DeliversInventoryReports`.

`RequireTls` is the easiest to read. It refuses every S3 action on the bucket and its objects when `aws:SecureTransport` is `false`:

```hcl
{
  Sid       = "RequireTls"
  Effect    = "Deny"
  Principal = "*"
  Action    = "s3:*"
  Resource  = [local.bucket_arn, "${local.bucket_arn}/*"]
  Condition = {
    Bool = { "aws:SecureTransport" = "false" }
  }
}
```

Here `local.bucket_arn` is the bucket's ARN. Leave the policy unedited after applying.